**A valid export rejected at the Review step**

On a Claude Desktop on third-party (3P) version earlier than 4.23118.0, a claude.ai export may be turned away at the **Review** step of the import wizard, right after the click on **Import**, even when the export is valid. The remedy is getting the app to download the current Claude CLI binary (its helper program) and repeating the import. An export obtained by signing in is deleted when the wizard closes, so it has to be fetched anew beforehand. The message in this situation is "That doesn’t look like a claude.ai export".